Of Claude Fable 5.2, Opus 5.6, Sonnet 5.6 and Haiku 5.5, only Haiku 5.5 is listed as supporting 300k-token output. The other listed models are Claude Opus 5.5, Opus 5, Opus 4.8, Opus 4.7, Opus 4.6, Sonnet 5.5, Sonnet 5 and Sonnet 4.6. Reaching that length takes two further conditions: the request goes through the Message Batches API, and it carries the beta header `output-300k-2026-03-24`.